Turning a model off in Claude Desktop on third-party (3P) doesn't block it everywhere people use Claude. Three places lie outside the setting: subagents running on an SSH host where a launcher starts Claude Code, Claude Code used in a terminal, and the Claude add-in for Microsoft 365. An administrator shouldn't count on `deniedModels`, the list of turned-off models available from version 20.10192.0, to restrict models in any of those three.